A wholesale plant nursery restyled its footer, and the next morning the login link that carries an AI provider's logo had an underline and green text. Nobody had touched that link's own styles. The only change was a new rule for every link inside `.footer`.

The link is the Claude button, used for sign-in and for Linked billing in Claude Platform OAuth, a prerelease Beta Service that can change and might not suit production use. A rule in the site's own style sheet can override the button's styles, and the button then stops matching its documented picture, colors and sizes. The fix belongs in the site's rule, which should skip elements that have the `claude-button` class:

```css
.footer a:not(.claude-button) {
  color: green;
  text-decoration: underline;
}
```

A rule such as `.nav a` needs the same treatment wherever a Claude button sits inside it.